An interactive assistant and a nightly summarizer consume a streamed Claude response differently, yet in the Claude API Rust SDK both finish with the same call. The assistant loops over `try_next()`, prints each text fragment, and collects the complete message afterward. The summarizer wants only the complete message, so it has no loop at all. Each opens its stream with `accumulate()` and each ends by awaiting `final_message()`. The summarizer's version is this short:

```rust
let mut stream = client.messages().create_stream(params).accumulate().await?;
let message = stream.final_message().await?;
```